**Turning off tracing in the C# SDK's Google Cloud client**

An application that did not want the Anthropic C# SDK's native OpenTelemetry tracing had two ways to opt out when the feature shipped on 2026-10-14 in Anthropic.GoogleCloud 0.2.0. One route needed no change to the client's initialization and consisted of setting this value:

```
ANTHROPIC_OPEN_TELEMETRY=false
```

The other route was taken in C# code, by initializing the client with the `OpenTelemetry` option turned off:

```csharp
OpenTelemetry = false
```